**Q: Every request in my Claude Message Batch repeats the same long product manual, and only the question changes. How should I structure that in Python so the manual is cached?**

Prompt caching works with the Message Batches API. Define one `system` list, put `"cache_control": {"type": "ephemeral"}` on the text block that holds the large document, and pass that same list to every request. Only `messages` varies.

```python
from anthropic.types.message_create_params import MessageCreateParamsNonStreaming
from anthropic.types.messages.batch_create_params import Request

shared_system = [
    {"type": "text", "text": "You answer questions about a product manual."},
    {
        "type": "text",
        "text": manual_text,
        "cache_control": {"type": "ephemeral"}
    }
]

message_batch = client.messages.batches.create(
    requests=[
        Request(
            custom_id=f"manual-{i}",
            params=MessageCreateParamsNonStreaming(
                model="claude-opus-5-6",
                max_tokens=16000,
                system=shared_system,
                messages=[{"role": "user", "content": question}]
            )
        )
        for i, question in enumerate(questions)
    ]
)
```

The manual lives in `shared_system`, built once outside the comprehension, and each user message carries a single question.